A link between organizations in Anthropic's Verification Portal can't be undone by the company that made it. This matters to a company offering zero data retention (ZDR) on Claude to its end customers (its own customers) from several organizations that aren't linked yet. It should settle beforehand whether they stay separate. Separate organizations each need their own acceptance of the ZDR terms. If the company prefers to link, it checks for reasons to wait, links the organizations at https://portal.anthropic.com/linked-accounts, and accepts a single time.